Encrypting with a key your organization holds is possible whether your data from Claude's most capable models sits in your bucket or in storage run by Anthropic. An Anthropic-managed key is also accepted in both setups. Where the bucket is yours, Anthropic recommends supplying your own key; that setup is Enterprise Frontier Safeguards (EFS), a beta offering. The setup with Anthropic's storage is the default, known as Anthropic managed.